Release 13.0.0 of the `Anthropic` NuGet package marks the point where the Anthropic C# SDK began using Claude API version `2026-10-21`, and no earlier release uses it. Every Claude API request uses an API version, and this SDK applies the one that was current when its major version was released. An application on an older major version therefore needs the upgrade to 13.0.0 in order to move to `2026-10-21`. Anthropic's guide "Migrating to API version 2026-10-21" explains how to upgrade.